An audiovisual technician at a university is scripting the phone setup of the campus meeting rooms. For voicemail work he had used short permission strings with nothing on the end, such as `phone:read:voicemail`, and he is hunting for the same short form for rooms.

He will not find one in the granular scopes reference of the Zoom plugin, a partner-built Claude plugin in Anthropic's knowledge-work-plugins repository. That reference pairs Zoom API endpoints with OAuth scopes, the permission strings an app requests. Every Zoom Phone endpoint for Zoom Rooms is listed only with `:admin` and `:master` scopes, and none has an unsuffixed scope. Reading one room, for instance, is listed as:

```
phone:read:room:admin
phone:read:room:master
```

This holds for adding, updating, listing and removing rooms, and for their phone numbers and calling plans. His script needs a suffixed scope for each room endpoint it calls.